An engineer who sends requests to Claude Models on Google Cloud (Google managed) should know about one gap in coverage. It is worth noting while enrolling in Enterprise Frontier Safeguards (EFS), in beta on Google Cloud's Agent Platform, which keeps encrypted copies of covered prompts and responses in Cloud Storage buckets. The feature that does not cover these Google managed requests is Access Transparency.